**I'm splitting up tickets for rolling out command-line sign-in on self-hosted Claude Managed Agents. Which parts belong to the admin, and which to the engineers?**

There are four steps, divided two and two.

The administrator handles the first pair:

1. Register a native application in the identity provider.
2. Add it to the issuer entry under `auth.issuers` in the settings file, with `login_client_id` and `login_scopes`, and restart the servers.

Every developer handles the second pair individually:

3. Log in with `./cma-server-admin login https://cma.example.com`, which writes an `ant` CLI profile named `cma-server`.
4. Point the `ant` CLI at the server by running `export ANTHROPIC_BASE_URL=https://cma.example.com` in a terminal kept for it.

Make the fourth step prominent in the ticket, because `ant` can send requests to `api.anthropic.com` when the variable is unset.